**If I have Claude write my prompt test cases for me, which kind of model should do the writing?**

A faster model like Haiku is the sensible pick. That is the recommendation in the Claude Academy course "Claude with Amazon Bedrock" for automatic generation of an evaluation dataset, meaning the input examples that are later combined with your prompt and sent to Claude. The reason given is volume: you are generating multiple test cases, so speed is useful. The recommendation concerns the step that produces the test data, such as a list of AWS tasks that call for Python, JSON, or regex solutions. The alternative to automatic generation is writing the test cases by hand.